**Handling an API key when coding with Claude in the terminal**

Someone who works with an API key, the credential that grants access to an API, needs a way to manage it when using Anthropic's terminal coding product. In Claude Code, which helps write, review, and ship code, keys can be managed through named values that programs read from their running environment. These values are environment variables, and the Claude Help Center refers to them as API key environment variables.